Each turn of an agent on the Claude API has to process the context it carries, including old tool results the agent no longer needs. When nothing like compaction or tool-result clearing trims that content, the whole accumulated pile is processed again turn after turn, and the delay grows as the context gets longer. This length-dependent delay is prefill latency, a cost that applies even when the run stays under its context window limit.